The Code session sandbox in Claude Desktop on Claude for Government constrains Claude, and it does not constrain a user who decides to loosen it. Through their own Claude Code settings, a user can widen which files sandboxed commands may read or change. A user can also exempt specific commands in a Claude Code settings file; an exempted command then runs outside the sandbox, under the permission mode that user selects for the session.